Collecting the pieces of a streamed Claude response and dealing with failures along the way are jobs that application code need not take on from scratch. A Messages API stream arrives as many small events, and network issues or timeouts can interrupt it. The recommended practice for error recovery is to lean on what the client library already provides for these tasks: the built-in message accumulation and error handling capabilities of the Claude SDKs.